Kenji wrote one generic Go helper that accepts a `*pagination.PageCursor` result and prints a table for his internal admin tool. It accepts his environment listings without complaint, but the compiler rejects it as soon as he feeds it a listing of agent sessions.

The cause is a different return type in the Anthropic Go SDK. The beta method `client.Beta.Sessions.List` sends GET /v1/sessions and returns `*pagination.BidirectionalPageCursor[anthropic.BetaManagedAgentsSession]`.

```go
// params is an anthropic.BetaSessionListParams
var page *pagination.BidirectionalPageCursor[anthropic.BetaManagedAgentsSession]
page, err = client.Beta.Sessions.List(ctx, params)
```

The list methods for environments, environment work, agent versions and session events all return `pagination.PageCursor` instead. Kenji can keep his helper for those four and add a second code path typed for `BidirectionalPageCursor` to handle sessions.